The Security model reference page for MCP tunnels in Claude Enterprise explains what a tunnel protects and what remains. An MCP tunnel connects Claude to MCP servers through routes, and a route maps a name to an internal URL of the form `scheme://host:port`. It sits beside three other reference pages for Claude Enterprise tunnels: Configuration, Network requirements, and Limits and credentials.